A people-operations specialist at a software company handles seating. New hires get a desk of their own, departing staff give theirs up, and the finance team asks how much the shared desks at one site are used.

The Zoom Rooms API, as inventoried in the Zoom plugin's `rooms.md` (anthropics/knowledge-work-plugins), keeps desk assignments on one path with three methods and reports usage on another:

```
PUT    /workspaces/{workspaceId}/assignment
GET    /workspaces/{workspaceId}/assignment
DELETE /workspaces/{workspaceId}/assignment
GET    /workspaces/usage
```

Setting an assignment uses PUT, with operation ID `setADeskAssignment`; the inventory lists no POST or PATCH for that path. GET reads the assignment (`Getadeskassignment`) and DELETE removes it (`Deleteadeskassignment`). For the finance question, `GET /workspaces/usage` (`getHotDeskUsage`) returns a location's hot desk usage. All four calls belong to the Workspaces tag and use the base URL `https://api.zoom.us/v2`.